**Before and after: fixing a repository whose skills were all misplaced**

A billing service kept four skills in Git, and none was announced when a Claude Managed Agents (beta) cloud session mounted the repository. At session start the platform looks for exactly `.claude/skills/<skill-name>/SKILL.md`, measured from the repository root.

Before:

```text
.claude/skills/SKILL.md
.claude/skills/tools/code-review/SKILL.md
skills/release-process/SKILL.md
skills/release-process/scripts/run_checks.sh
packages/invoices/.claude/skills/invoice-tests/SKILL.md
```

Each `SKILL.md` failed for a different reason. The first, a style guide, lay loose in `.claude/skills` with no directory of its own. The second was grouped under `tools`, which pushed it past the single level of depth that the scan allows. The third was in a `skills` directory outside `.claude`. The fourth had the right shape but sat inside a package subdirectory instead of the root. That last case is milder: the skill isn't announced at the start, though it can still surface when the agent reads files under `packages/invoices`.

After:

```text
.claude/skills/style-guide/SKILL.md
.claude/skills/code-review/SKILL.md
.claude/skills/release-process/SKILL.md
.claude/skills/release-process/scripts/run_checks.sh
.claude/skills/invoice-tests/SKILL.md
```

All four skills now have a directory directly under the root `.claude/skills`. The depth rule concerns where `SKILL.md` sits, so `release-process` keeps its `scripts/run_checks.sh` subfolder; a skill can carry scripts and resources next to its instruction file. The files had been written in the `SKILL.md` format used for uploaded custom skills, which is also the format for repository skills, so their contents stayed as they were.

The scan runs only once per session, so the team started a new session to load the corrected layout.